Sprint planning is tomorrow, and Ilya, a product manager, must decide what to add to a math helper that the company's agent uses. The engineers' list is guesswork about what the model reaches for.

The Claude Cookbook "Tool evaluation" recipe collects such suggestions from the agent itself: its prompt requires specific, actionable improvements inside `<feedback>` tags. In the September 2025 sample report (Python, model set to `claude-sonnet-4-6`), the agents proposed functional changes to the example `calculator` tool as well as better documentation. They suggested supporting common functions such as `round()`, `sqrt()`, `sin()` and `cos()`, plus basic modules like `math`. They also suggested accepting multiple syntax styles for common operations like exponentiation, since the tool took `**` and failed on `^`.

Ilya's team can run their helper through the recipe and draw backlog items from the Feedback sections.